**A classifier added a reviewer who can't approve**

In Claude Approvals, a public beta on Team and Enterprise plans, a custom classifier that has `reviewers` in its `tools` may add someone who is unable to approve the pull request. The fix has an order. First, edit the classifier's prompt so that the person is no longer added, and merge that edit. Next, wait five minutes. Finally, post this comment on the pull request:

```text
@claude approvals rerun
```